After Claude Code finishes working toward a completion condition, you can still review the run from your terminal in the same session. The summary covers the condition, the way it ended, how long it took, how many turns it used and its output tokens. It applies when nothing is currently active and the earlier goal was either achieved or ended by its own stop rule. To see it, enter the bare command:

```text
/goal
```